**Five things that must support the new model before you switch to Claude Sonnet 5.6**

Platform, deployment, region, SDK, and gateway (if you route through one) are the five places to check for support when a Messages API application changes to Claude Sonnet 5.6. That check goes together with pointing requests at the new model ID, `claude-sonnet-5-6`. No starting model is exempt, whether the code ran on Claude Haiku 4.5 or 5.5 or on Claude Sonnet 4, 4.5, 4.6, 5, or 5.5. Testing belongs in development first, with the production cutover afterward.